**`session.ttl_hours`**

`ttl_hours` is an optional field in the `session` block of the Claude apps gateway's `gateway.yaml`. It sets the lifetime of the bearer tokens the gateway mints after sign-in and defaults to `1`. When the identity provider (IdP) issues refresh tokens, the CLI silently refreshes before expiry. A shorter lifetime deprovisions developers faster, and a longer one makes fewer round-trips to the IdP.

```yaml
session:
  ttl_hours: 1
```